`name` is the single required argument of the `anthropic_beta_rbac_group` resource in the Anthropic Terraform provider. It is a String and holds the name of the RBAC (role-based access control) Group being managed. The provider's schema describes the field as "Not uniqueness-enforced," so nothing in it requires the name to differ from that of another group. Every other argument or attribute of the resource is optional or read-only.